The dashboard for a logistics company's route-planning agent flips a badge to "workspace running" the moment a new run is created. Its author assumed that a successful create call meant a container was up and waiting for work.

That assumption doesn't match how Claude Managed Agents behaves. In this hosted service, Anthropic runs the agent loop and, for a `cloud` environment, provisions a sandboxed container per session, where the agent's tools execute. A session is a single run. Calling `sessions.create()` resolves the session's resources, such as mounted files and repositories, but the call does not itself provision the sandbox.

So the badge should claim less. A successful `sessions.create()` shows that the resources resolved, and "session created" is the accurate label. It is no evidence that the container already exists, so the dashboard shouldn't present it as such.